**Troubleshooting: one Claude Enterprise group refuses every change**

*Symptom.* A tool that uses the Admin API renames and edits most groups in a Claude Enterprise without trouble. For one group, the rename returns 400, and so do a deletion and any membership change. The Enterprise Admin API key holds `write:rbac_groups`, so the scope is not the cause.

*Likely cause.* The group belongs to the identity provider. Every group carries a `source_type` with one of two values:

| `source_type` | Origin | Admin API access |
| --- | --- | --- |
| `"direct"` | Created by the enterprise, through the API or at `https://claude.ai/admin-settings` | Every group endpoint |
| `"scim"` | Provisioned by the identity provider | Read only |

*Confirming it.* `GET /v1/organizations/rbac_groups` needs `read:rbac_groups` and returns both kinds in one list, so appearing there does not mean that a group is editable. With the Anthropic Python SDK:

```python
import anthropic

client = anthropic.Anthropic()

for group in client.beta.organization.rbac_groups.list(limit=20):
    if group.source_type == "scim":
        print(f"read-only: {group.id} {group.name}")
```

Group calls go through `client.beta.organization`. Invite calls, such as `client.organization.invites.list`, have no `beta` segment, so a path copied from invite code needs that segment added.

In the raw response, each `rbac_group` object sits in `data` and has `id`, `name`, `source_type`, `role_ids`, `created_at` and `updated_at`. The fields `has_more` and `next_page` sit beside `data`.

*Fix.* Make the tool check `source_type` first and send writes to `direct` groups only. A `scim` group returns 400 for a rename, a deletion or a membership change because the identity provider owns it, and no retry through the Admin API alters that ownership.